# How to add a GitHub Enterprise Server marketplace in Claude Code

A plugin marketplace is a git repository that serves as a catalog of plugins for Claude Code. These steps apply when that repository lives on GitHub Enterprise Server (GHES), a self-managed GitHub instance. GHES support is available on Team and Enterprise plans. Replace `github.example.com` and the repository path with your own values.

**1. Give the whole git URL.** Claude Code always reads the short `owner/repo` form as a github.com repository, so that form never reaches your instance. HTTPS is the recommended protocol:

```bash
/plugin marketplace add https://github.example.com/platform/claude-plugins.git
```

**2. Use SSH only from a machine that already trusts the host.**

```bash
/plugin marketplace add git@github.example.com:platform/claude-plugins.git
```

Git runs non-interactively under Claude Code, and an SSH connection is rejected when the host has no entry in the machine's `known_hosts` file. Pairing an HTTPS URL with a git credential helper removes that requirement.

**3. If a policy error blocks the command, talk to your admin.** The block means that your organization limits which marketplace sources developers can add. Your admin needs to add a `hostPattern` entry for the GHES hostname in managed settings, the organization-wide policy configuration for Claude Code. This entry allows all marketplaces on the instance, so the admin does not have to list repositories one at a time:

```json
{
  "strictKnownMarketplaces": [
    {
      "source": "hostPattern",
      "hostPattern": "^github\\.example\\.com$"
    }
  ]
}
```

The JSON belongs in `managed-settings.json` or in an equivalent MDM policy.